Leadfeeder is a connector for Claude, listed in the Claude marketplace on claude.com under the tagline "Find, enrich, and act on the companies on your site". Its listing describes two things the product shows: which companies are visiting a user's website, and how well each of those companies fits the user's ideal customer. The marketplace page carries an "Add to Claude" link for connecting it.